Returning from two weeks away, a backend developer needs to catch up on what colleagues wrote in Linear, leave a reply of his own, and see the team's planning periods. He would like to do it by asking Claude instead of clicking through the tracker.

The Linear connector for Claude provides two comment tools and one cycle tool that fit this. The tool `list_comments` lists comments, and `create_comment` adds a new one. For cycles, the connector has `list_cycles`, which is the only tool in its list of 22 with cycles in its name.

Planning cycles is one of the uses that the connector's Claude marketplace listing names, alongside creating and updating issues, tracking progress and coordinating development tasks, all with natural language.